Clouds are clearing, and an amateur astronomer's observation planner has stopped answering. The developer sees a Claude API 400 error from `claude-fable-5-2` about a thinking block "bound to a different conversation", and plans to add a resend button plus code that strips out the one block the message names.

Neither would work. Preserved thinking checks each thinking block against the content before it. A resent request carries the same history, including whatever the code altered, so it fails again. Removing only the named block isn't enough, even though the message says to remove it.

What stops the errors is `thinking.block_binding.prefix_mismatch_behavior` set to `"drop_block"`, sent with the beta header `anthropic-beta: thinking-binding-controls-2026-08-01` on every later request. It can cost more and affect quality and latency. If a secret, personal data or injected text was removed, or requests turn thinking off, the thinking is removed by hand instead.